**Searching documents, wikis and code repositories from Claude**

Company information can sit in several places at once, such as a document, a wiki page or a code repository. A Claude marketplace listing describes a way for Claude to search across those kinds of sources: "Search across all your organization's connected data sources—documents, wikis, code repositories, and more." That listing belongs to Glean, whose connector reaches Claude through Glean's Remote MCP server.